After each prompt tweak, Viktor tries five tickets by eye and decides whether the sorting "feels better". His product owner wants evidence before launch, and impressions won't do.

The testing and evaluation step of the Claude Cookbook guide "Classification with Claude" (May 19, 2024) replaces spot checks with a measurement. The procedure uses test data, a set of queries whose correct labels are known. It iterates over the test queries, passes each one to the classification function, and compares the predicted category with the expected category. Analysing those results shows how effective the system is and where it can be improved. The guide does this with 68 test examples of insurance support tickets. Viktor can set aside labeled tickets of his own as a test set and run the same loop after every change to his Claude prompt.